**Quizlet in the Claude marketplace: flashcard generation inside a conversation**

Quizlet is one of the plugins listed in the Claude marketplace, where it carries the tagline "Flashcards, instantly". Its purpose is to produce flashcards without the user leaving Claude. The listing names three kinds of starting material: a prompt, a file, or a set of notes. Any of the three can be turned into flashcards. According to the listing, the user's part is to ask for a flashcard set on any topic, and "Quizlet handles the rest."

The plugin provides two tools, meaning the named operations that it makes available in Claude:

- `generate-flashcards`
- `get-flashcards-generation-status`

The Quizlet listing gives these two names without describing their inputs or outputs. Going by the names, the first concerns creating the cards and the second concerns checking the status of a generation.

For students, the listing describes two study situations: cramming for an exam and doing a quick review between classes. In either one, the student has two places to use the cards. The flashcards can be reviewed within Claude, where they were generated, or the full set can be opened in Quizlet, which offers different study modes. A student with a file of lecture notes, for example, could ask for a set based on that file, go through the cards in Claude, and later open the same set in Quizlet to study it in another mode.